**Blocked managed servers that start loading after an update**

A server listed in an organization's `managed-mcp.json` can silently begin loading in Claude Code after an upgrade, even though the allowlist used to block it. Servers without any `${VAR}` expansion do this starting at v2.1.259, and servers whose expansion is confined to `env` do it starting at v2.1.305. Administrators whose users run v2.1.304 or earlier should check beforehand which file servers `allowedMcpServers` shuts out. The fix is either one `managed-mcp.json` per user group or entries in the managed-settings denylist, `deniedMcpServers`.